**We set up hooks in our organization's Claude Code settings. Can a plugin an employee installs change what those hooks see or overrule them?**

Not where the sec-default mod is seated. Claude Code's sec-default, the security default for organizations, sits outermost in the chain and continues every `classic.*` event past the user tier, the tier where a person's installed plugins run. It does this with `next.to(e, "append")`, which moves on to the organization's append tier. As a result, the organization's settings hooks (its classic hooks) see the engine's input, and the answer they give stands.